**Saving a Claude conversation as a skill**

A skill is a saved set of instructions for one task. After Claude builds a good deck, a message in that same chat turns the conversation into one:

```
Save the way we built this deck as a skill named territory-review. It should ask which quarter to cover, use the same Salesforce reports and stage definitions, cite the report and its pull date in every footer, and end with a slide of assumptions.
```

Save the skill when Claude finishes. If skills are off for you, keep your first message and reuse it instead.